An engineer at a hotel chain drafts a runbook for retiring one of three servers that link Claude to a room inventory tool. The draft starts with "delete everything on the box."

Claude Enterprise MCP tunnels have a set order for removing one install of the tunnel stack, meaning the copy on one cluster or host:

1. Find out which installs share the certificate authority (CA).
2. Move the CA if added hosts stay.
3. Test a remaining install.
4. Stop the departing install.
5. Revoke its tokens.
6. Revoke its CA if nothing else uses it.
7. Delete its credentials.

Deleting first would break this sequence, because step 2 copies files from the first host's `data/` directory. Step 1 supplies the fingerprints that step 6 needs, and that matters because revoking a CA makes requests fail immediately on any install still using it.